`/triage-issue` is a skill offered by the Atlassian MCP plugin, the Claude marketplace integration between Claude Code and Atlassian Cloud products such as Jira. It performs two actions on issues: it categorizes them and it prioritizes them. Other skills in the same plugin include `/spec-to-backlog` and `/generate-status-report`.

```
/triage-issue
```